File content from the Claude Files API can be read in C# either as a stream or as a string. Both routes start from the `HttpResponse` that `client.Files.Download` returns for a given file ID. Call `ReadAsStream()` on it for the stream, or `ReadAsString()` for the string. Using `client.Files` without a beta header requires version 12.41.0 or later of the Anthropic C# SDK.

```csharp
using var response = await client.Files.Download("file_011CNha8iCJcU1wXNR6q4V8w");
await using Stream content = await response.ReadAsStream();
```